**Q: I'm new to purchasing. I assumed the "certification" clause in Claude for Manufacturing's supplier-quote-request skill just means ISO 9001 for every supplier. Is that right?**

Not quite. In the clause list used by the supplier-quote-request skill of the Claude for Manufacturing plugin, the certification clause obliges a supplier to hold a current registration to the *applicable* standard, and the list names three. ISO 9001 is the standard for general work, AS9100 is the one for aerospace, and IATF 16949 is the one for automotive. So ISO 9001 is the general case, but an aerospace or automotive part points to a different registration. The word "current" is also part of the obligation: the clause asks the supplier to hold a registration that is in force now.